**Request access** is the option at claude.ai/science that lets a member of an organization ask an Owner for Claude Science, Claude's set of research plugins and interactive viewers. It applies when the organization hasn't set up Claude Science and allows requests for it. On a Team plan, Claude may also offer **Request access** in a chat on a computer. The request reaches Owners on the **Requests** tab in **Organization settings**, under **Notifications** or **Home**.